**When I fetch a Managed Agent through the Claude API, how can I tell Anthropic's skills apart from the ones we made ourselves?**

Look at the `type` of each entry in `skills`. In the sample response of the beta Get Agent endpoint (`GET /v1/agents/{agent_id}`), every entry has `skill_id`, `type` and `version`:

```json
{
  "skills": [
    {"skill_id": "xlsx", "type": "anthropic", "version": "1"},
    {"skill_id": "skill_011CZkZFNu9hAbo3jZPRgTmx", "type": "custom", "version": "2"}
  ],
  "version": 1
}
```

The Anthropic skill has type `"anthropic"` and the ID `xlsx`, while the custom skill has type `"custom"` and an ID beginning with `skill_`. One detail matters for parsing: a skill's `version` is a string such as `"2"`, whereas the agent's own top-level `version` is a number.